**Q: How long can I leave a Claude Code session idle before the next message gets expensive?**

On a subscription you have an hour, and on an API key five minutes. Those are the lifetimes of the prompt cache, which stores already-processed conversation so it can be reloaded cheaply. Each turn resets the clock. On an API key, this setting extends the lifetime to an hour:

```
ENABLE_PROMPT_CACHING_1H=1
```

Come back after expiry and the next turn prefills, meaning processes as input, the whole conversation again. According to Lydia Hallie's August 14, 2026 article on Claude Code sessions, resuming an old session almost always triggers this too, because the cache is usually gone by then and the system prompt gets rebuilt at launch anyway.